**Q: We're a small dev team and would rather just get going by ourselves. What do we get if we build on Claude Platform without going through sales?**

Anthropic calls this route "Build on your own," and it is meant for launching your own generative AI-enabled products on Claude Platform, its offering for access to the Claude API. It includes access to all Claude models, usage-based tiers and rate limits that increase automatically. Pricing is pay-as-you-go. Deployment is self-serve through the Claude Console, and prompting guides and developer docs are provided. Teams that need custom rate limits or hands-on help have a separate route, which is to contact Anthropic's sales team for extra support.